To follow a dynamic workflow in Claude Managed Agents while the server executes the agent's program in the background, a developer looks at the session's event stream. Every such execution, called a workflow run, reports there. In the beta released on October 9, 2026, those reports arrive as events whose names follow the pattern `workflow_run.*`.